Marisol's agent team drafts grant applications for a museum. She wants a stronger model to offer a second opinion while the lead agent is working, and she was about to build a fourth worker agent just to review drafts.

An advisor entry in Claude Managed Agents (beta) fits this need. The `multiagent` roster of a coordinator, the agent that runs the specialists, can hold one kind of entry that is not an agent: `{"type": "advisor", "model": ...}`. It names a stronger model that the coordinator can consult mid-turn. With the Anthropic Python SDK, she passes this field to `client.beta.agents.create` along with `betas=["managed-agents-2026-04-01"]`:

```python
multiagent={
    "type": "coordinator",
    "agents": [
        funder_researcher,  # agent ID
        budget_builder,     # agent ID
        {"type": "advisor", "model": "claude-opus-5"},
    ],
}
```

The advisor has no tools, and it can't be spawned or messaged like a subagent. Work that needs web search or file reading still belongs to a specialist agent.